An HVAC dealer asks for a new post about a cooling unit he featured last month, with the price included. The social-content-engine skill in Anthropic's small-business plugin tells Claude not to reuse the earlier number. Its gotchas file gives the bad version: "The mini-split was USD 2,400 last time we posted — I'll use that again." Instead, Claude is to read the Shopify field `variants[].price` fresh for every post that names a number. Prices change between sessions and the calendar is long-lived, so a figure carried over from an earlier run is routinely stale, and a wrong price in a public post cannot be quietly fixed after a hundred people have seen it. If the Shopify connector returns no price, Claude is to say the price is unavailable and ask the owner.